**Q: Silly question maybe, but why do part numbers get a typewriter-style font in the Claude for Manufacturing house look?**

They are set in a monospace font on purpose. The plugin's artifact style guide treats part numbers and work order numbers as identifiers, not prose, and so assigns them to its mono font, IBM Plex Mono. The aim is that strings which look alike can be told apart at a glance. The guide illustrates this with two example part numbers, `PN-4471-B` and `PN-4471-8`, which differ only in the final character, a letter B in one and a digit 8 in the other.